**`send_message` and `wait_for_message` counts in the sample team run**

`send_message` posts text to other agents, and `wait_for_message` blocks until one arrives; both are custom tools in the Claude Cookbook's async multi-agent recipe for the Anthropic Python SDK. In the sample run of the fixed three-agent team, with `MODEL = "claude-opus-4-8"` (Claude Opus 4.8), the trace was:

```
helper1: 1×send_message, 1×wait_for_message
helper2: 1×send_message, 1×wait_for_message
lead: 2×send_message
```

The lead had no `wait_for_message` call. Both helper introductions came to it automatically, attached to the result of a `send_message` call that it made itself.